The ip-clause-review skill in Anthropic's ip-legal plugin checks `## Matter workspaces` in the practice-level CLAUDE.md. If `Enabled` is `✗`, the default for in-house users, it uses practice-level context. If workspaces are enabled with no active matter, Claude asks: "Which matter is this for? Run `/ip-legal:matter-workspace switch <slug>` or say `practice-level`." With an active matter, it loads that matter's `matter.md` for context and overrides and writes outputs to `~/.claude/plugins/config/claude-for-legal/ip-legal/matters/<matter-slug>/`. Another matter's files are never read unless `Cross-matter context` is `on`.